**Which toolset settings are shared and which are browser-only**

A URL policy, a file policy and a state report can be set on Claude's browser SDK toolset but not on its computer SDK toolset. Both classes are in beta in Python and TypeScript, with option meanings identical across the two languages. The browser-only settings are `url_policy` / `urlPolicy`, `file_policy` / `filePolicy`, and the state report, which Python supplies through the `_browser_state` method and TypeScript through `browserState`. Three options work on either class and make up the computer class's whole list: `configs`, `confirm`, and `tool_configs` / `toolConfigs`.